After a merger, two coffee roasters keep separate workspaces in one Slack Enterprise Grid and both set up the same sourcing channel. One side turned Claude on for it. The other side never did, and the Slack defaults have Claude off, yet its report shows `true`.

In the Claude Tag API, a beta for Claude Enterprise organizations only, `enabled` can cross Grid workspaces, and no other setting does. When neither the channel nor its own workspace sets `enabled`, a `true` stored for that channel under another workspace of the Grid overrides the Slack defaults. A read with `include_inherited=true` returns that `true`.

The report can still mislead. In channels shared across workspaces, Claude might follow the Slack defaults alone, and no API response shows when that happens, so the `true` doesn't prove that Claude is on.